**Q: An agent of mine on Claude Managed Agents unpacks third-party archives. Is there a flag to stop it from picking up `CLAUDE.md` files inside them?**

No dedicated flag exists; only disabling the `read` tool turns this off. In a Claude Managed Agents (beta) cloud environment, reading a file with `read` can also load `CLAUDE.md` and `AGENTS.md` as instructions. They come from that file's directory and its parents, up to the sandbox's working directory. Files they reference with `@` and a path, like `@docs/setup.md`, load too, as far as five references deep. Such a reference can point anywhere in the sandbox, `@/etc/hosts` included. Treat any archive, package, or repository that someone outside your team can write as untrusted input.